Four steps come before implementation when Claude builds a Model Context Protocol (MCP) server under Anthropic's guide: understanding modern MCP design, studying the MCP protocol documentation, studying the framework documentation, and planning the implementation. Together they make up Deep Research and Planning, which is the first of four main phases in the high-level workflow. That workflow belongs to the mcp-builder skill, published in the anthropics/skills GitHub repository.